**So with `transcripts_storage` set to `internal`, copies of my transcripts get saved in Anthropic's storage?**

No. For this field, `internal` means there is no External Storage and therefore no copies are made. `inference_data_privacy.transcripts_storage`, in the Claude API's `BetaWorkspace` object, controls where copies of two things go: the Workspace's transcripts and its cases, which are Anthropic's safety findings about those transcripts.

To have copies made, the `type` needs to be `external`, which sends them to the External Storage named by `external_storage_id`. A recent change to the setting may not have taken effect yet. The field appears only if the corresponding feature is enabled and the request sends `efs-2026-10-01` in the `anthropic-beta` header.